The Compliance API feed receives Access Transparency events within 2 business days of the action they describe. That window applies to both event types on Claude Platform: `anthropic_access`, written when Anthropic personnel view covered content, and `cmek_preserve`, written when Anthropic preserves content beyond standard retention. Because delivery can take that long, do not treat the feed as a channel for real-time alerts.